A rules referee for a tabletop wargame runs on `claude-fable-5-2`, and Claude's reasoning behind earlier rulings has always stayed in context. The developer pastes in one setting from another Python project, assumes it merely restates normal behavior, and finds that older reasoning is now dropped:

```python
betas=["context-management-2025-06-27"],
context_management={"edits": [{"type": "clear_thinking_20251015"}]},
```

That edit enables thinking block clearing, a beta context editing strategy on the Claude API. With no `keep` value, it applies `{type: "thinking_turns", value: 1}` on every model. Fable models such as `claude-fable-5-2` keep all prior thinking by default, but a per-model default is used only for requests that contain no `clear_thinking_20251015` strategy at all.

Two fixes restore the earlier behavior. The developer can remove the edit so that the model's own default returns, or state the intent with `{"type": "clear_thinking_20251015", "keep": "all"}`.